**Q: It looks like the Chat SDK × Claude Managed Agents demo lets anyone in, and that's why it only listens on localhost. Do I have that right?**

That's accurate. The demo `getUser` function in `src/bot.ts`, which is the auth boundary of `managed-agents/chat-sdk` in anthropics/claude-quickstarts, trusts every caller. For that reason the default bind is loopback (`127.0.0.1`). Replace `getUser` with your real session lookup before you set `HOST`. If a deploy ships before that replacement is made, keep platform-level access protection on it. The quickstart's `skill.md` covers this under "getUser is the security boundary".